**Design note: what a per-environment workspace layout isolates**

Our plan gives development, staging and production each their own Claude Platform workspace, meaning a separate division of one organization. This note records where the boundaries fall.

**Requests.** Any request that is not organization-level (Admin API calls are organization-level) is confined to a single workspace and sees only what that workspace holds. On the Claude API, the type and scope of the Developer API key select the workspace. On Claude Models on Google Cloud (Anthropic managed) and Claude Platform on AWS, those key types do not apply and the workspace is named in the request.

**Stored resources.** Skills made with the Skills API, files made with the Files API and Message Batches made with the Batch API belong to their workspace. Production requests cannot use a file uploaded in staging. Prompt caches stay separate per workspace too, on the Claude API and some cloud platforms.

**MCP tunnels.** These are partly scoped and partly shared. Each tunnel is created in a workspace, and the Console's **MCP tunnels** list, like the Claude Managed Agents MCP server picker, shows just the current workspace's tunnels. The limit of 10 active tunnels, however, counts across the whole organization, so our three environments split those 10 among them.

**Tunnel credentials and roles.** An API key cannot manage tunnels. Automation needs an access token with `workspace:manage_tunnels`, which comes from Workload Identity Federation. People working in the Claude Console need the admin organization role to manage tunnels, while organization developers get a view without the ability to make changes.